**Q: After restoring our self-hosted Claude Managed Agents database, an agent made a tool call that it had already made once. Bug?**

It's expected behavior. When you restore a database backup in self-hosted Claude Managed Agents, unfinished agent turns run again. Because the turn is rerun, the tool calls inside it can be repeated, which is most likely what you saw.

For example, if a turn had called a tool and then not reached its end, the rerun can call that same tool a second time. Treat this as one of the known effects of a restore, alongside the loss of everything that clients wrote since the backup started.